Each item in `agent_identity.wag.authorization_servers`, the list of OAuth authorization servers for workload authorization grants in self-hosted Claude Managed Agents, has four fields, and none has a default. `issuer` is required and must be exactly the issuer URL in the authorization server's metadata. `urls` is required as well. `client_id` and `allowed_step_up_scopes` are optional. Fill in `client_id` when the authorization server needs a registered client. There is no client secret, because the agent identity signing key authenticates the client.